Setup scripts and SessionStart hooks run in a fixed order when a Claude Code cloud session starts. The setup script goes first, before Claude Code launches; it runs only in cloud sessions and is skipped when a cached environment (a saved filesystem snapshot) exists. SessionStart hooks follow once Claude Code has launched. They run in local sessions as well as cloud ones, and on every session, resumed sessions included.